A special education co-teacher has been handed plans before that mention an organizer which never shows up on the students' handout. She wants the support to be on the page, with a reason for using it.

The `k12-lesson-plan-creation` skill in Claude for Teachers requires every English language arts (ELA) lesson to include at least one visual scaffold that appears concretely on the student page. The scaffold is either a `fill_table` organizer or an annotation key. Claude is told to register it in `shared` and pull it via `from_shared`, so that the same scaffold appears in the lesson plan with the teacher-facing rationale beside it. She sees what her students see, along with the explanation.

A second rule also covers all ELA lessons: overall timing and the timing of each part must be realistic, and the lesson must not be overloaded.